A founder named Ife is about to type "make me a board deck for Q3" and wonders what else Claude needs to hear.

A good Claude Cowork prompt for building a deck from connected sources does three things. First, it states the decision the deck has to support, such as whether a platform consolidation is paying off despite churn. Second, it lays out the path through the tools: which tracker to start from and what trail to follow outward. Third, it names the deliverables. Claude Academy's example prompt ends like this:

```
Create a PowerPoint deck (12–15 slides) with speaker notes, an Excel data appendix, and a two-page Word brief. Make an argument, not a summary.
```

Ife rewrites her request so the question, the starting document and the three files are all spelled out.